Before asking for budget, a staff engineer needs two things: a picture of how a team structures agents so that it can hand them whole pieces of work, and some sign that the shift shows up in numbers her leadership will read.

The Code with Claude session on CyberAgent, given by the tech lead of MG-DX, covers both. According to its description, the speaker explains the agent and workflow architecture they built to move from "using AI" to "delegating to AI," and then what those changes look like in the metrics. The architecture part speaks to her first need and the metrics part to her second. The session also covers how MG-DX's tech lead says they redesigned their development process around AI as a default assumption, which gives context for the architecture.